Back from three weeks of leave, a partner in a boutique IP firm cannot recall which engagements she has set up for Claude or which one she was last working in.

One command in Anthropic's `litigation-legal` plugin answers both questions:

```
/litigation-legal:matter-workspace list
```

The plugin keeps each client engagement in its own matter workspace, a folder under `matters/` that contains a `matter.md` file describing the matter. For `list`, the `matter-workspace` skill tells Claude to enumerate `matters/*/matter.md` under `~/.claude/plugins/config/claude-for-legal/litigation-legal/` and print a table of the matters with their status. The active matter, the one currently selected, is marked in that table. The subcommand takes no slug, since it covers all of her matters at once, and from the table she can see whether she needs to switch before resuming work.